**Decision guide: which WebFetch safety message did Claude Code show?**

Claude Code's WebFetch tool checks a URL's hostname against Anthropic's domain safety blocklist before loading the page. Three messages can come out of that check. Match yours below.

**`Claude Code is unable to fetch from example.com`**
The check finished and said that this hostname can't be fetched. No request reached the host, because the check comes first.

**`The safety check for domain example.com is rate-limited`**
The check endpoint returned HTTP `429`: your network has made too many domain checks. The limit is shared, and it can remain exhausted for minutes. Claude is told not to loop or sleep, to go on without the page, to report the rate limit, and to try once more later at most. When sessions on your network run into this frequently, set `skipWebFetchPreflight: true` in settings to skip the check.

**`Unable to verify if domain example.com is safe to fetch`**
The request for the check failed, timed out, or came back with some other error status. If your network blocks `api.anthropic.com`, you have two options: add that domain to the allowlist, or skip the check with `skipWebFetchPreflight: true` in settings.

**Consider your Claude Code version before deciding.** Before v2.1.285, a rate-limited check produced the `Unable to verify` text, so on those versions that message may mean HTTP `429` and not a blocked network. Before v2.1.286, the rate-limit message had different wording:

```text
The safety check for domain example.com is temporarily rate-limited (too many domain checks from this network). Retry after about a minute; retrying sooner will fail the same way.
```